Before a vendor meeting, the head of research at a fund that invests abroad asks how much material a research tool actually covers, and whether it goes beyond regulatory filings. For Kepler, the startup behind the Kepler Finance research platform, Anthropic's article of April 30, 2026 gives the figures. Kepler had indexed 26M+ SEC filings, 50M+ public documents, 1M+ private documents and 14,000+ companies across 27 global markets, and it did so in less than three months. The coverage isn't limited to filings: the platform also indexes earnings call transcripts, IR (investor relations) presentations, consensus estimates and private data. Claude's role is to make that volume of unstructured data usable by interpreting questions against the entire corpus.